After updating the trace server's address in the add-in manifest, Fatima finds that spans from the Claude add-in for Microsoft Office still arrive at the old server. She inherited this Google Vertex AI deployment from a predecessor and doesn't know everything he configured.

Precedence is the first thing to check. In a direct provider deployment of Office agents (Amazon Bedrock, Google Vertex AI, or a gateway), three channels can supply the custom OpenTelemetry collector keys `otlp_endpoint` and `otlp_headers`, and later channels override earlier ones. Manifest parameters are read first, then Entra claims, then the bootstrap response. The bootstrap response wins.

Fatima should look for a `bootstrap_url`, which points to a JSON endpoint that the add-in calls at startup, and see whether its response still holds the old address. Next come users' `extn.otlp_endpoint` claims. Her manifest value takes effect only where no later channel supplies one.